**A teammate says a "keep working" system prompt eliminates unfinished sessions on Claude Fable 5.2 for free. True?**

Neither claim holds. Anthropic replayed recorded sessions from an agentic coding product on Claude Fable 5.2 at `medium` effort, using a version of its "Finishing work" text, a system prompt section that tells the model to persist until the requested work is done. About half as many sessions ended with unfinished work that could have been continued. That is a large reduction, though not elimination.

The gain was uneven. Most endings that ask permission or offer to continue went away, but endings that list what remains and then stop did not. It also had a cost: output tokens rose by about 30 percent.